A head of marketing has been told to publish far more next quarter while her budget shrinks. She asks whether volume and spending can move in opposite directions. Anthropic's case study on Copy.ai, a go-to-market AI platform, reports that they did for teams using its Claude-powered tools. According to the case study, those tools reduced workloads by enabling marketing teams to produce four times the output for a quarter of the cost. It names two places where companies saved resources. One was a decreased need for expensive outsourcing, and the other was lower overhead costs associated with content production. The ratio matches the case study's headline figures of a 4x increase in content output and a 75% reduction in content creation costs.